An organization with more than 20 Claude Tag bundles will not see them all in one default response, because 20 items is the default length of a list. The same holds when listing a bundle's credentials, domain entries or targets. To read further in the Claude Tag API (beta, Claude Enterprise plan), take the value of `next_page` from the response and repeat the request with that value in the `page` parameter.